**Why there is no advisor tool definition to write for an agent**

Someone setting up Claude Managed Agents who wants sessions to receive advice from another model has no tool to define. The setup is a small object in the agent's configuration with two fields, a `type` of `"enabled"` and the advising `model`:

```json
{"type": "enabled", "model": "<advisor model>"}
```

That object is placed inside the agent's `multiagent` block, as the member named `advisor`.